**The four installation preference values for Plugins**

`"auto_install"`, `"available"`, `"not_available"` and `"required"` are the strings that can express a Plugin installation preference on the Claude platform. The list has four entries and no others. In the beta organization Plugins API, which is served under `/v1/organizations/plugins`, the type that takes one of these values is `BetaPluginInstallationPreference`.